**Finding and writing the path to an MCP server for Claude for Desktop**

To get the full location of a Model Context Protocol (MCP) server project, macOS and Linux users can run `pwd`, and Windows users can run `cd` in Command Prompt. An absolute path is what Claude for Desktop needs in order to launch the server. A Windows path needs care in JSON: either double each backslash (`\\`) or switch to forward slashes (`/`). The finished path goes into the server's `args` in `claude_desktop_config.json`.